To have an existing Claude skill assessed, Anthropic's skills guide recommends asking "Review this skill and suggest improvements". To produce a new skill from a description, the suggested wording is "Help me build a skill using skill-creator". One tool covers both jobs, generating skills as well as reviewing them and offering recommendations. That tool is the skill-creator skill, which comes built into Claude.ai and can also be used with Claude Code.